The founder of a small software company has built a scheduling product on Claude and wants large businesses to be able to buy it. He has heard that Anthropic lists such tools for enterprise buyers, and he is unsure whether the instruction to contact an account team is meant for him.

That instruction is for buyers. On the Claude Marketplace, which features Claude-powered tools for enterprise customers, there are two paths. An organization with an existing Anthropic commitment talks to its account team to start using some of that commitment on partner solutions. A company looking to sell on the Marketplace applies as a partner.

Since the founder wants to offer his product, his step is the one labeled "Apply as a partner".